`safeguards_storage` is optional within the `inference_data_privacy` block of `anthropic_beta_workspace`, in the Anthropic Terraform provider. It controls where data retained by Anthropic's safeguards systems goes. When it is left out, a new workspace gets `internal`, or `none` with zero data retention, and an existing workspace keeps the value it has. If an existing Workspace can't change to `external`, the resource's documentation says to create a new one with that storage.